Model support for web domain restrictions on Claude Platform reads "all models" for every API and platform pairing where the feature is listed. The feature sets `allowed_domains` or `blocked_domains` on the `web_search` and `web_fetch` tools. The Messages API carries it with Available status on five platforms, and Managed Agents carries it in Beta on three. Status and API differ from row to row, while the model coverage stays the same throughout.